If all Claude has to do is locate sources on the web, or read pages you can direct it to, operating your own browser for the browser use tool is heavier than the job requires. The Claude API can run this kind of work itself through server tools, leaving you no browser to manage. Those lighter options are the web fetch tool and the web search tool.